No environment variable exists for `git.private_hostnames`; on a self-hosted Claude Managed Agents server it can be set only in the YAML settings file. It lists those hostnames from `git.allowed_hostnames` that resolve to a private address, and each one is written without a port. For every Git hostname outside this list, the server connects only to the host's public addresses. The setting has no default.